**Why would anyone pick Claude Opus 5.5 over 5.6 after Claude Opus 4.5?**

*Surely the higher number is simply the answer. And would choosing 5.5 mean a whole different migration?*

Claude Opus 5.6 (`claude-opus-5-6`) is the default choice: Anthropic's November 23, 2026 notice told Claude Opus 4.5 users to move to it. The notice made one exception. Claude Opus 5.6 has a data retention requirement, and an organization that can't meet it should move to Claude Opus 5.5 (`claude-opus-5-5`) instead.

The migration work largely overlaps. The Claude Opus 5.6 migration guide lists what to change, and most of those changes, though not all, also apply to Claude Opus 5.5. "What's new in Claude Opus 5.6" explains how the two models differ.